The `inspection-to-capa` skill in Claude for Manufacturing is meant for requests such as "run the CAPA chain," "take this nonconformance through to an 8D," or "inspection to CAPA," and for anyone asking for the full corrective-action workflow. No connector is required. When Microsoft 365 and the plant's ERP (Oracle NetSuite or Infor M3) are connected, the skill reads from them; when they are not, it works from pasted findings and file exports.